Thinking blocks from Claude Fable 5.2 (`claude-fable-5-2`) are restricted in three ways. They work only in the account that produced them or in one linked to it. No model released earlier can read them, and that includes Claude Fable 5.1. The history-editing check, which concerns changes to earlier turns of a conversation, is enforced for every account. Compatibility does run forward: Claude Fable 5.2 reads earlier models' thinking blocks on the Claude API and, where offered, Google Cloud Vertex AI.